Leaving permissions unspecified still results in a policy. In the Claude Managed Agents beta, an agent that includes the pre-built toolset `agent_toolset_20260401` with no permission settings gets the toolset's default. You can read it in the create response, where the tool entry carries `"default_config": {"permission_policy": {"type": "always_allow"}}`. The policy in force until you configure a different one is `always_allow`.